3d-terrain-design-for-games is a component of the 3D Terrain Design for Games plugin on the Claude marketplace. It is meant for use when someone needs the landscape, terrain or heightmap of a real place for a game, or of a place that should look like a real one. It also applies when someone asks where to get such a thing, or which website or tool makes one.